A QA engineer named Tomás wants to point Claude Code at one file and have tests written for it in a predictable order, without spelling out the procedure every time. The example `gen-test` skill in the claude-code-setup plugin's skills reference records that procedure once. A skill is a set of instructions in a `SKILL.md` file, and this one receives its target through `$ARGUMENTS`, the placeholder that holds whatever the user types after the skill name. It then gives Claude four steps:

```
Generate tests for: $ARGUMENTS

1. Analyze the source file
2. Identify functions/methods to test
3. Generate tests matching project conventions
4. Place in appropriate test directory
```

Claude is told first to read the file and pick out the functions or methods that need tests. It then writes tests in the project's conventions and puts them in the appropriate test directory. Tomás supplies only the target.